An Anthropic SDK major-version upgrade guide is the authoritative list of changes for moving the SDK package itself from one major version to the next. It is kept in the SDK's GitHub repository; the Python SDK, for example, has one for 0.x to 1.x. If some other upgrade document disagrees with it, the guide in the repository wins and is the one to follow.